**Q: Must I grant `roles/aiplatform.user` specifically? We'd rather not hand out that exact role just to call Claude.**

That exact role isn't mandatory. What Claude Models on Google Cloud (Google managed) requires is a permission: the identity making the calls needs an IAM role that includes `aiplatform.endpoints.predict`. Agent Platform User (`roles/aiplatform.user`) is one role that contains it, and a different role carrying the same permission meets the requirement.

The role is only half of the Google Cloud setup. You also need a Google Cloud project that can use Agent Platform. Google Cloud's "Anthropic Claude models on Agent Platform" page lists the project setup steps, and its "Enable partner models" page gives details on the permission.